One matter's files stay closed to work on another unless the setting `Cross-matter context` is `on`. With matter workspaces enabled, output goes to `~/.claude/plugins/config/claude-for-legal/ip-legal/matters/<matter-slug>/` and context comes from that matter's `matter.md`. A user with no active matter is asked to run `/ip-legal:matter-workspace switch <slug>` or to answer `practice-level`. In-house users have workspaces off by default and get practice-level context. These rules govern `invention-intake`, the invention-screening skill in the ip-legal plugin of Anthropic's claude-for-legal repository.